**How to get web-based answers and research in unified Claude**

In the unified Claude experience, chat and Claude Cowork share one conversation, and web search and Research start in different ways.

**Web search needs no action from you.** There is no toggle to turn on. Ask your question, and Claude searches the web when a search helps. On Team and Enterprise plans, an Owner can turn web search off for the whole organization, so ask an Owner about that setting if Claude never searches.

**Research is something you select.** There are two ways to do it. One is to type this command in the message box:

```
/deep-research
```

The other is to click the **+** button below the message box and choose **Research**.

**Your chat memory informs the work.** Claude draws on memory from your chats in the tasks it does for you. The exception is memory from Cowork tasks that ran only on your computer, which stays with those tasks. If the background for your request came up only in such a task, restate it in your message.

**You can follow the task away from your desk.** Anything you start on web or desktop also appears in Claude Mobile for iOS and Android. From the phone you can see how far the task has come, reply to questions Claude asks, and redirect the work. It's also possible to begin on the phone, in which case Claude continues the task in the cloud.